An auction site for vintage cameras is written in PHP. Its listing assistant already lets the SDK execute a price-history function whenever Claude asks for it. The owner now wants a cataloguing agent on Managed Agents and assumes the PHP SDK has a matching helper for sessions.

Two different lists apply. The tool runner, a beta helper that automates the loop of tool calls and results, ships in the Python, TypeScript, C#, Go, Java, PHP and Ruby SDKs. The session tool runner, which executes a developer's tools for a Managed Agents session's custom tool calls while the session runs the agent loop, is listed for Python, TypeScript and Go only. C#, Java, PHP and Ruby are absent from that second list.

The listing assistant can stay on the PHP tool runner with the Messages API. To use the session tool runner, the cataloguing agent's tool code belongs in Python, TypeScript or Go.